**Q: I'm confused about "delivery" in MCP. Both the Tasks and Events WG and the Transports WG seem to touch it. Who owns what?**

The split in Model Context Protocol (MCP) governance follows the layer. The Tasks and Events WG owns Tasks and durable execution, plus event callbacks, subscriptions, and application-level delivery semantics. The Transports Working Group owns binding-specific carriage and guarantees, meaning how a given transport binding carries messages and what it promises about them. The two groups coordinate wherever Tasks and durable execution depend on multi-round-trip requests, request association, stateless operation, or binding behavior. What a subscription means is a Tasks and Events question, and what a binding guarantees while carrying it is a Transports question.